The support team of a university IT department keeps hearing "I tried to log in to Claude and nothing happened." A developer building their troubleshooting console searches Claude events by `user_id` and finds no record of the sign-in being started.

The Compliance API Activity Feed (`GET /v1/compliance/activities`) describes who performed each activity in an `actor` object, whose `type` decides the available fields. An action that occurred before sign-in completed has the type `unauthenticated_user_actor`. One example is the activity `sso_login_initiated`.

This actor's key fields are `unauthenticated_email_address`, `ip_address` and `user_agent`. The email field has a different name from the `email_address` found on `user_actor`, the type for signed-in users. To surface these attempts, the console should check for `actor.type` equal to `unauthenticated_user_actor` and match the person's address against `unauthenticated_email_address`.